**Code review: `extract_code_and_response`**

Under review is the Python helper from the Claude Cookbook recipe "Using Haiku as a sub-agent" (published March 13, 2024). It takes the text of a Claude Opus 5.5 (`claude-opus-5-5`) reply that was asked to contain matplotlib code and returns two values, the code and the prose.

```python
def extract_code_and_response(response):
    start_tag = "<code>"
    end_tag = "</code>"
    start_index = response.find(start_tag)
    end_index = response.find(end_tag)
    if start_index != -1 and end_index != -1:
        code = response[start_index + len(start_tag) : end_index].strip()
        non_code_response = response[:start_index].strip()
        return code, non_code_response
    else:
        return None, response.strip()
```

**Comment 1: both tags are required.** The condition joins two tests with `and`, so code comes back only if `<code>` and `</code>` are both present. A reply that opens a block and never closes it falls to the `else` branch, the same as a reply with no tags at all. That branch returns `None` for the code and the whole stripped reply as the non-code text, so callers need to handle `None`.

**Comment 2: trailing prose disappears.** On the success path, `non_code_response` is the slice `response[:start_index]`, which ends where `<code>` begins. Anything written after `</code>` is in neither return value. For the input `"Sales fell. <code>x = 1</code> See the chart."`, the function returns `"x = 1"` and `"Sales fell."`, and the last sentence is lost.

**Comment 3: the returned code is untrusted.** The helper only slices strings and does not inspect what lies between the tags. The recipe passes the result to Python's `exec` for its demo, while warning that doing so with model-written code outside of a sandbox is not good practice. In production, the extracted code belongs in a sandboxed environment.